**New to this. I clicked Open Claude Console for Claude Models on Google Cloud (Anthropic managed), hit Continue on a Google permission screen, and now it says to try again. What went wrong?**

A likely cause is an unticked checkbox. Google might show a consent screen asking you to allow the Claude Console. On it, pick the same Google account that you use in the Google Cloud console. If a checkbox labeled **See, create, edit, and delete your Anthropic-managed Claude Platform resources** appears, select it first and only then click **Continue**. When the box is shown and left unselected, the Claude Console can't connect and prompts you to retry. Go through the flow again and tick the box this time.